**Diagnostics for TypeScript and JavaScript projects in Claude Code**

For Claude to see type errors and find definitions by symbol in TypeScript or JavaScript files, Claude Code needs a language server on your machine. Running `npm install -g typescript-language-server typescript` provides the required binary, `typescript-language-server`. The code intelligence plugin that uses this binary is named `typescript-lsp`, and that single plugin covers both languages. It takes effect in terminal sessions and not in cloud sessions.